Before any long Claude conversation can be summarized in the background, a Python notebook needs an Anthropic SDK client and a model to call. The lines below provide both: a pip install, a `load_dotenv()` call from `python-dotenv`, a `client` built with `anthropic.Anthropic()`, and `claude-sonnet-4-6` as the model. They open the Claude Cookbook's session memory compaction recipe from January 2026.

```python
%pip install -U anthropic python-dotenv

import anthropic
from anthropic.types import MessageParam, TextBlockParam
from dotenv import load_dotenv

load_dotenv()
client = anthropic.Anthropic()
MODEL = "claude-sonnet-4-6"
```